Priya maintains a tabletop-game assistant built on the Claude API in Python. After a long evening of play, the message history gets too large, and her fix of deleting the oldest messages makes the assistant forget earlier plot decisions. She wants to shrink the history while keeping what mattered.

The technique is compaction, and a minimal hand-built version has three steps:

1. Render the conversation to a plain-text transcript.
2. Ask the model to summarize that transcript.
3. Replace the old messages with a fresh message list that contains only the summary.

The agent then continues from the summary. Each compaction costs inference, because a summarizing call runs, and the summary may drop specific numbers or exact phrasing. For production, the Claude API offers a tested native version, the `compact_20260112` context edit (beta `compact-2026-01-12`), which adds automatic triggering and correct tool-use pairing.